**Q: I know KPMG is huge. It's over a quarter of a million people, right? And what do they all do?**

Yes, that's right. Anthropic's November 23, 2026 Claude article interviewing KPMG's Todd Lohr puts the figure at more than 276,000 employees and describes KPMG as one of the world's largest professional services firms. Those employees provide audit, tax, and advisory services across 138 countries and territories. The article adds a point that shapes how the firm approaches AI: much of the data KPMG handles belongs to its clients, who are often in highly regulated industries.